To tell which computer action a tool-use block describes in the Claude Messages API, read its `name`, such as `"screenshot"` or `"scroll"`, beside `toolset_name: "computer"`. The remaining fields are `type: "tool_use"`, an `id` string matching `^[a-zA-Z0-9_-]+$`, a `caller`, and an `input` specific to the action. This shape is shared by the toolset's block types, among them `ComputerScrollToolUseBlock` and `ComputerScreenshotToolUseBlock`, whose fields are:

```
type: "tool_use"
id: string
caller: ToolUseCaller
input: ComputerScreenshotInput
name: "screenshot"
toolset_name: "computer"
```